"Can the test script use real orders without us committing them?" asks an engineer on a print shop's Claude-powered quote assistant. His current habit is pasting order messages into a local file and deleting it after each run.

An eval for a Claude app has a runner, usually a plain Python script that sends each input through the app before grading. That runner can do the fetching. The repo stores only the identifiers of the chosen inputs, and the runner retrieves the real messages at eval time, so nothing sensitive ever lands on disk.

This pattern applies when production data contains PII that can't sit in a repo or falls under a retention policy. A second option moves the work to the data's owner, who pulls a sample and anonymizes it personally before it becomes test material.